**Ticket: add Claude access to the Maven billing service and the Go gateway**

*Goal.* Both services will call Claude Models on Google Cloud (Anthropic managed), the Anthropic-run Claude API that is reached through our Google Cloud project. The SDK client for it is in beta in both languages.

*Task 1, Java.* The class to use is `GoogleCloudBackend`, and it takes two artifacts at version `3.27.0`. Add both to the Maven dependencies:

```xml
<dependency>
    <groupId>com.anthropic</groupId>
    <artifactId>anthropic-java</artifactId>
    <version>3.27.0</version>
</dependency>
<dependency>
    <groupId>com.anthropic</groupId>
    <artifactId>anthropic-java-google-cloud</artifactId>
    <version>3.27.0</version>
</dependency>
```

Should the service move to Gradle, the equivalent lines are:

```kotlin
implementation("com.anthropic:anthropic-java:3.27.0")
implementation("com.anthropic:anthropic-java-google-cloud:3.27.0")
```

*Task 2, Go.* Fetch the package, noting the `v2` in its path, and create the client with `googlecloud.NewClient()`.

```bash
go get github.com/anthropics/anthropic-sdk-go/v2/googlecloud
```

*Blocked until these are confirmed.* Dependencies alone don't make a call succeed.

- The Google Cloud project has an active subscription.
- Setup of the project's Anthropic organization is complete.
- The identity each service runs as holds the IAM role `roles/claude.user`, granted on the project.
- Application Default Credentials are available for that identity.
- We have the project ID and the ID of the workspace that requests will use.
- Anyone testing from a local machine has the gcloud CLI installed.

*Done when.* Both builds resolve the new dependencies and every item above is checked off.